`read` is a built-in tool in `agent_toolset_20260401`, the prebuilt toolset of Claude Managed Agents. It reads a file from the local filesystem. The tool is not limited to plain text: besides text files, it can read images, PDFs and Jupyter notebooks.